`run` and `toolResult` must not be called from inside a member of a browser toolset driver in the Anthropic TypeScript SDK (beta), because either call made there would wait on itself. When one member of a `BetaAbstractBrowserToolset20260801` subclass needs the behavior of another, it calls that member's method directly on the instance, as this line inside a member does with `screenshot`.

```ts
const shot = await this.screenshot(ctx, screenshotInput);
```